The Optimization Function Selection skill, part of the bio-research plugin in Anthropic's knowledge-work-plugins repository, instructs Claude to begin Phase 1 (project categorization) with three questions. What is the primary goal, chosen from A (fundamental knowledge), B (tool/technology), C (invention/application) or D (something else)? What would success look like in 3-5 years? Who cares if this succeeds? Claude and the user then select the right optimization function together and position the work for maximum impact.